For other account providers, a fleet-maintenance log app builds one long browser link holding every authorization parameter. The developer planned to copy that code for the step where trucking firms agree to have Claude usage billed to their own organizations.

That step is Linked billing in Claude Platform OAuth, and it requires pushed authorization requests (PAR, RFC 9126). The flow has three parts:

1. The back end sends the authorization parameters, with its client authentication, in a `POST` to `https://auth.claude.com/v1/oauth/par`.
2. `auth.claude.com` returns a `request_uri`.
3. The app uses that `request_uri` in the browser redirect to the approval page, `https://auth.claude.com/oauth/authorize`.

If the `request_uri` has expired or was already used, `auth.claude.com` shows an error page and doesn't redirect the browser, so the app starts over with a new pushed request. Claude Platform OAuth is a Beta Service, and its endpoints can change.